# Worked Example: Taking One Claude API Key Through Its Lifecycle

This example follows a single API key in an organization using the Claude API. In each request, `{api_key_id}` stands for the key's ID. All four requests use POST, and the end of the path decides what happens.

**Step 1: Update the key.** An administrator needs to make a change to the key and calls Update API Key. The path ends at the ID:

```
POST /v1/organizations/api_keys/{api_key_id}
```

The method matters here, because a GET to that identical path is the Retrieve API Key endpoint, not an update.

**Step 2: Pause the key.** The project that uses the key goes on hold, so the administrator disables it. The key stays off until someone enables it again.

```
POST /v1/organizations/api_keys/{api_key_id}/disable
```

**Step 3: Resume.** Work on the project restarts. Enable API Key turns the disabled key back on.

```
POST /v1/organizations/api_keys/{api_key_id}/enable
```

**Step 4: Retire the key.** The project ends and the key has no further use, so the administrator revokes it.

```
POST /v1/organizations/api_keys/{api_key_id}/revoke
```

Step 4 differs from step 2 in one respect: it is permanent. Revoke API Key turns the key off for good and can't be undone, whereas the disabling in step 2 was reversed in step 3. Had the administrator revoked the key when the project was merely paused, step 3 would not have been possible.